Planning how long a Claude Opus integration can stay on one model starts from the tentative earliest retirement dates, all in 2027, for Anthropic-operated platforms like the Claude API. February 5 comes first, for `claude-opus-4-6`. April 16 applies to `claude-opus-4-7`, May 28 to `claude-opus-4-8`, and July 24 to `claude-opus-5`. September 22 is the date for `claude-opus-5-5`, and the latest, December 21, is for `claude-opus-5-6`. All six hold Active status, and each date is a "not sooner than" bound.